**Q: I keep hearing people mention Claude Code. I've only ever chatted with Claude, so what is it actually for?**

Claude Code is the way to use Claude in your terminal, the text window where you type commands to your computer. The Claude Help Center sums it up in one line: "Use Claude in your terminal to write, review, and ship code." That description names three jobs. You can have Claude write code, you can have it review code, and you can use it to ship code. If your goal is software work and you want Claude at the command line while you do it, Claude Code is the Anthropic product that matches that need.